Priya runs a small bookkeeping firm and spent an afternoon in Claude Code building an agent for month-end chores. The build went through several rounds, and she wants one clear picture of what she ended up with.

The GitHub repository anthropics/launch-your-agent includes a Claude Code skill for that moment: `wrap-up`, version 0.2.0. It closes out, or later revisits, a build on Claude Managed Agents. The skill refreshes the agent's overview page, recaps every primitive (building block, such as a Session or Deployment) she now owns, and shows the run log and live status. It also suggests 1–2 next upgrades tailored to her case and does a hygiene sweep. She runs Claude Code inside the repository folder, where the skills load automatically, and types:

```
/wrap-up
```

The repository is a reference implementation that is not maintained.